The Zoom plugin, a Claude plugin for planning, building and debugging Zoom integrations, lives under `partner-built/zoom-plugin` in Anthropic's `knowledge-work-plugins` GitHub repository. Among its files is a macOS troubleshooting guide for the Zoom Video SDK, titled "macOS Common Issues". It sorts problems into four categories: session join failures, an unavailable camera, microphone or share, render or participant state mismatches, and framework/load issues. Each category comes with a short list of checks.